**Q: Our admins want to publish an internal plugin for the whole company from a script. Is there a Claude API call for that?**

Yes, the Create Plugin endpoint of the Claude Plugins API, `POST /v1/organizations/plugins`. One request creates a Plugin owned by the organization together with its first version, built from the files you upload. The request body is `multipart/form-data`: the version's files go in parts named `files[]`, and you can add two optional fields, `marketplace_id` (the plugin marketplace to put it in) and `release_notes`. Authenticate with an Admin API key that has the `write:plugins` scope. Only Claude Enterprise organizations can use the Plugins API; Claude Platform (Claude Console) organizations and organizations with HIPAA readiness enabled cannot.